Claude for Microsoft 365 is Anthropic's set of add-ins for Excel, PowerPoint, Word and Outlook, and it keeps the full context of one conversation as work moves among those four apps. Anthropic gives an example sequence: a user triages an email in Outlook, opens the attachment in Word to draft a memo in the team's template, builds the supporting analysis in Excel, and turns it into a deck in PowerPoint. At no step does the user have to re-explain the task.